**Q: Our in-house proxy handles `POST /v1/messages` but has no endpoint for listing models. I assumed that rules it out for Claude Desktop. Do we have to build one?**

No. `GET /v1/models` is optional for an LLM gateway used with Claude Desktop on third-party (3P). Without it, you supply the models yourself through `inferenceModels`, the explicit list for the model picker, and you give every entry the full model ID that your proxy accepts. Once all entries are full IDs, the app doesn't make the `/v1/models` call at all. The exception is `modelDiscoveryEnabled`: when that setting is `true`, the app still makes the call.